To look for community legal skills and read one before installing it, a user of the Legal Builder Hub plugin can say "browse" or "search skills". The watched registries are then searched, each match appears with its description, and the user is offered the full SKILL.md ahead of any install. This search is carried out by registry-browser, one of the skills in the plugin's Claude marketplace listing.